Jonas is about to demonstrate a partner's remote MCP server over a shared screen. The setup asks for an API key that becomes part of the URL, and he plans to stop sharing each time he types it or an error might echo it.

MCP Inspector v2 masks much of this. When he imports from a Server Card or a pasted `server.json`, any header or URL variable that the remote declares secret appears as a masked field, and its value is masked in the URL and header preview too. In the CLI, a value the card declares secret is masked in `--server-card` input errors and in the error envelope of any later failure, wherever it sits in the URL.

Two limits remain for Jonas. This masking applies to values declared secret, and a successful method's output isn't masked, so a result that contains the key would show it on screen.